**We normally rebuild vendor installers into our own packages before they go into MDM. Should I do the same with Claude Desktop's .pkg when replacing the older installs on our Macs?**

No, skip that step here. When you deploy the Claude Desktop `.pkg` over an earlier install, send it through your MDM (mobile device management) tool as downloaded, without repackaging it. This applies to third-party (3P) deployments that roll out the `.pkg` of 7.37095.0 or later so that standard users get updates without an administrator prompt. Two more conditions go with it: the package must be at least as new as the app on the Mac, and Claude Desktop shouldn't be running during the install.